L'Oréal is the world's largest cosmetics and beauty company, operating in over 150 countries with 37+ international brands, according to Anthropic's "The Enterprise AI Transformation Guide for Retail." The guide says L'Oréal deployed Claude to transform how 44,000 employees access and analyze business data. The traditional approach required building a custom dashboard for each ad-hoc question, which created bottlenecks that slowed decision-making.